A freshly provisioned host needs two preparations before a self-hosted Claude Managed Agents (beta) worker runs on it: the directory the worker will operate in must already exist, and the worker's user must be able to write there. `/workspace` is an example path, although macOS needs the full path of `~/workspace` instead. In Python, that path goes to `EnvironmentWorker` through `workdir`.

```python
EnvironmentWorker(
    client,
    environment_id=environment_id,
    environment_key=environment_key,
    workdir="/workspace",  # created in advance, writable by the worker's user
)
```